**Q: Once an Agent SDK session is running, is the plugin list frozen? I'd like to bring in another plugin midway.**

In the TypeScript Agent SDK it isn't frozen, provided you are on v0.3.301 or later. Take the `Query` object that `query()` returned, call `reloadPlugins()` on it, and list the new plugin directory in that call's `addPlugins` option:

```typescript
// q is the Query object that query() returned
await q.reloadPlugins({
  addPlugins: [{ type: "local", path: "/home/user/plugins/another-plugin" }]
});
```

Each `addPlugins` entry is a `{ type: "local", path }` object. Watch the path format: here `path` has to be absolute. That is stricter than the `plugins` option you set when starting a session, which also takes relative paths such as `"./my-plugin"`.